The **Settings** tab of a Sign in with Claude OAuth app (beta) in the Claude Console holds the **Test users** control, where you grant sign-in access while the app is in testing. For each person, type the email address of their Claude account and click **Add**. When all the addresses are in, click **Save changes**. Colleagues go through the same process as anyone else. The list has room for up to 10 people.